**Questions and answers on React bugs in the demo agent's debugging guide**

These answers come from the Debugging Guide for Autonomous Development, a prompt in the archived repository anthropics/riv2025-long-horizon-coding-agent-demo.

*A component isn't rendering. What should be logged?*
Its props and its state:

```javascript
console.log('[ComponentName] Rendering with props:', props);
console.log('[ComponentName] Current state:', state);
```

*State isn't updating. Where does the guide look?*
It asks whether the code creates new objects or mutates existing ones, whether the useEffect dependencies are right, and whether a state setter is missing.

*What lies behind "Too many re-renders"?*
The guide points to setState being called in render, to useEffect dependencies, and to unconditional state updates. useEffect dependencies therefore appear both here and in the checklist for state that doesn't update.

*What about "Invalid hook call"?*
The agent should ensure that hooks are at the top level, check for conditional hooks, and verify that the call is inside a functional component.

*What makes a log useful?*
Description and context. The guide sets a labeled log with an object of values against two bare ones:

```javascript
// GOOD: Descriptive with context
console.log('[VirtualFileSystem.writeFile] Starting:', {
  path: filePath,
  contentLength: content.length,
  mode: this.mode
});

// BAD: No context
console.log('here');
console.log(data);
```

*Where do the logs go?*
Inputs are logged at function entry points, decision data before conditionals, results after transformations, outputs before returns, and errors in catch blocks.